Priya found a typo in the setup instructions of a GitHub Action that her team uses, and she wanted to send a fix upstream. She had the repository anthropics/claude-code-base-action open and was about to fork it.

That repository is the wrong place for her change. Its README states that it is an automated mirror of the `base-action` directory of anthropics/claude-code-action, and it asks people not to submit pull requests or issues there. Contributions belong in the main repository. Priya should make her edit inside the `base-action` directory of anthropics/claude-code-action and open the pull request at https://github.com/anthropics/claude-code-action/pulls. If she only wanted to report the problem, the place to file it would be https://github.com/anthropics/claude-code-action/issues.